**Legal tutorials on Claude.com**

The legal tutorials on Claude.com are step-by-step guides for using Claude in legal work. Their topics include contract review, NDA triage (an NDA is a non-disclosure agreement), legal research workflows, and installing the legal plugins, and they cover more besides. Anthropic lists these tutorials among the resources in its guide "Claude for the legal industry."